**Q: New app for the Cardputer-Adv. I have to edit `main.py` to register it in the launcher menu, correct?**

No edit to `main.py` is needed. On a Cardputer-Adv running the Cardputer Buddy bundle, `main.py` is the launcher menu, and at boot it scans `/flash/apps/` and lists every `.py` file it finds as a menu entry.

The cardputer-buddy skill, part of the cwc-makers plugin in Anthropic's claude-plugins-official repository, gives the procedure: drop the file into `buddy/device/apps/` in your local `build-with-claude` clone, then push it to the device. Since the scan happens at boot, the new entry appears on the next boot. The push itself needs no re-flash:

```bash
python3 onboard/scripts/install_apps.py --port <PORT> --src buddy
```

Here `<PORT>` is the port that `detect.py` reported on its last run.